Before letting an AI assistant near the company's crypto records, a founder asks a blunt question: could it send our coins somewhere? For the Breezing connector for Claude, the listing in the Claude marketplace answers no. The connector cannot move funds.

The reason lies in how Breezing, the crypto accounting software behind the connector, gets its data. It reads blockchain and exchange data through public addresses and read-only exchange keys. It has no ability to sign transactions or transfer assets. What Claude can do through the connector is accounting work on the records: listing wallets and balances, categorizing transactions, starting calculations, generating reports and triggering the sync to an accounting platform. The founder can also revoke the Breezing API key that grants this access at any time.